**My shared Claude chat is showing in search results. What now?**

Just searched a phrase and found a Claude conversation I'd shared with a public link. How do I get it out?

Start by turning off sharing for that chat. Either open the Share menu and set it to Private, or go to Settings > Privacy > Shared chats. The public link (a Free, Pro, Max, and Ultra plan feature) stops working immediately, so nobody can click through from the search result and read the conversation.

The listing itself may linger for a while. Search engines remove dead pages and pages marked noindex (a request not to list them) on their own recrawl schedule, and that can take some time.